**Listing cloud Cowork sessions from a shell**

To see Cowork sessions from Anthropic-managed cloud environments at the command line, send two headers: a version header and an `Authorization` header with the Compliance API key after `Bearer`. Here the key comes from the `ANTHROPIC_COMPLIANCE_API_KEY` environment variable:

```bash
curl https://api.anthropic.com/v1/compliance/apps/sessions/remote \
    -H 'anthropic-version: 2026-10-21' \
    -H "Authorization: Bearer $ANTHROPIC_COMPLIANCE_API_KEY"
```

The request reaches List remote sessions, which answers with session metadata only; transcripts come from the messages endpoint.